Take two teams building on Claude Managed Agents. On the first, a developer hand-tunes one agent's system prompt and tool list over time. On the second, the application itself has to provision agents from code. The first team should store its agent and environment definitions as version-controlled files and sync them using `ant apply`, because that route is preferred for anything under human maintenance. The second team has the case that the SDK's `agents.create()` serves: it does the same job as the files, expressed in code.